**Q: A friend told me that only the PhD-level Claude Campus Ambassadors get paid and that everyone else is a volunteer. Is that how Anthropic runs it? And is there a fee to join?**

Your friend is mistaken. All selected Claude Campus Ambassadors receive a USD3,600 cash stipend, subject to program terms. The figure is the same on all three tracks: undergraduates leading a Claude Builder Club, master's students leading Claude Campus Conversations, and PhD students or postdocs leading Claude Science workshops. As for fees, there are none. Anthropic's program is free to apply to and free to participate in.